Hearing from hundreds of real people at the same time, in a structured conversation, is the job of the research platform Remesh. Researchers who want open-ended answers alongside polls, rankings and audience segmentation get all four combined on that one platform. Claude's marketplace carries a listing for Remesh, which sums it up as "Research conversations with real people at scale."